To let someone without a Claude account open a Claude artifact, note that direct and organization-wide sharing both require signing in, and organization-wide sharing on Team and Enterprise plans admits only people signed in to that organization. One option lets most artifacts open with no account at all. It has limits: a doc or sheet still demands sign-in and is view-only through the link, and certain other artifacts hold back some or all content until the visitor signs in. That option is "Anyone with the link." Legacy artifacts, made in a chat, have rules of their own.